A QA lead at a game studio worries that AI-generated ads will either remove her role or bury her in cleanup. Sett's experience, as told in Anthropic's case study, points to neither. With Claude, using Opus 4.5 as the core model of its agentic system for playable ads, Sett cut by 50% the refinement needed to bring AI output to production-ready quality. The system still requires a human in the loop to QA and polish output for maximum production quality. The reviewer stays, and the case study attributes the smaller workload to Claude's higher-quality output, which needs far less refinement within that process.